Did the deploy come before the latency rose? An on-call engineer should answer that question before approving a rollback for a latency alert. The linked pull request and the latency dashboard are the two things to open in order to check the sequence. This is the review step in Claude Tag's on-call workflow, where Claude proposes a fix in the alert's thread and waits for the engineer's approval there before rolling back.